**Quick write across macOS, Windows, and Linux: a comparison**

Quick write is the Claude Desktop feature for dictating with Claude into other apps. According to the Claude changelog of December 17, 2026, it was rolling out in beta for macOS, Windows, and Linux (X11) on the Free, Pro, Max, and Ultra plans. The table sets the three operating systems side by side.

| | macOS | Windows | Linux (X11) |
|---|---|---|---|
| Where to enable | Settings > Desktop app | Settings > Desktop app | Settings > Desktop app |
| Switch under Quick write | Dictate anywhere | Dictate anywhere | Dictate anywhere |
| Key to hold | Right Command | Right Ctrl | Right Ctrl |

**What differs.** The key is the first difference: Mac users hold Right Command, while Windows and Linux users share Right Ctrl. The second is a permission step that the changelog gives for macOS, where the user allows Accessibility and Microphone access when asked. For Linux, the changelog specifies X11.

**What is shared.** Enabling the feature follows one path on all three systems, through the Desktop app page of Settings and the Dictate anywhere switch. The manner of speaking is also the same: the user holds the key and says what they want to write as they would normally talk.

**A condition to check.** If the computer has a Claude device policy, quick write remains off until an admin turns it on.